Two coworkers at a logistics company read that Anthropic's models had come to Microsoft's workplace assistant, yet neither saw the choice on screen. One used the assistant for research and the other built automated agents, and both asked what they had missed.

Access depended on opting in. Claude in Researcher, Microsoft's reasoning agent, began rolling out on September 24, 2025 through Microsoft's Frontier Program, and it went to Microsoft 365 Copilot licensed customers who opted in. For building agents, users could also opt in through the Frontier Program to try Claude in Copilot Studio. The research user therefore needed a Microsoft 365 Copilot license and the opt-in, while the agent builder needed to opt in through the same program. Getting started also involved an admin enabling access to Anthropic models in the Microsoft 365 admin center.